# Worked example: reading toolset calls in the Claude beta Messages API

A tool call in the Claude beta Messages API appears as a `tool_use` block. For the browser and computer toolsets, `name` identifies the tool and `toolset_name` identifies its toolset. The `id` values below are made up.

```json
{
  "type": "tool_use",
  "id": "example_1",
  "input": {},
  "name": "cursor_position",
  "toolset_name": "computer"
}
```

This is a `BetaComputerCursorPositionToolUseBlock`. It asks for the cursor's current (x, y) pixel coordinate. The block can also carry `caller`, an optional `BetaToolUseCaller` that tells whether the model invoked the tool directly or a server tool did so on the model's behalf.

```json
{
  "type": "tool_use",
  "id": "example_2",
  "input": { "text": "hello" },
  "name": "type",
  "toolset_name": "browser"
}
```

Here the input is a `BetaBrowserTypeInput`. The required `text` holds the literal string to type at the current focus, and the optional `tab_id` is absent.

```json
{
  "type": "tool_use",
  "id": "example_3",
  "input": { "duration": 10 },
  "name": "wait",
  "toolset_name": "browser"
}
```

This `BetaBrowserWaitInput` requests a ten-second pause. A `duration` of 45 would be out of range, since the field runs from 0 to 30 seconds.

The browser's `zoom` tool has a comparable limit on `BetaBrowserZoomInput`. Its `region` must contain four numbers, no more and no fewer, ordered [x0, y0, x1, y1]. They are viewport pixels in the same coordinate space as a full screenshot, as in this input:

```json
{ "region": [0, 0, 200, 150] }
```